Creating, renaming, and deleting databases are all part of restoring self-hosted Claude Managed Agents from a backup, which is why Kubernetes deployments require a database administrator login. The current database isn't removed until someone deletes it, so room for two databases is needed on disk. The old release's archive and settings must also be at hand, with idle cleanup switched off. These items are among the prerequisites to check before the restore begins.